After an hour spent reading through tool definitions, the developer of a beekeeping-records agent still can't find where to attach a smarter model for second opinions. Her agent runs on Claude Managed Agents, and she wants it to get a course correction while reconciling a season of hive inspections.

She is looking in the wrong spot. Managed Agents sessions support an advisor in beta, meaning a higher-intelligence model that reads the conversation and offers a plan. There it belongs to the agent's own configuration and is not defined as a tool. She adds it to the agent's `multiagent` block, putting the advisor model in `model`:

```
"advisor": {"type": "enabled", "model": ...}
```

With that enabled, the session's primary thread can consult the advisor model in the middle of a turn and then carry on with the reconciliation.